# Code review: handling Claude Code's `system/init` event

This Python function receives the parsed `system/init` event, the session metadata that `claude -p --output-format stream-json` emits.

```python
def check_init(event, cli_version):
    can_receipt = cli_version >= MIN_VERSION
    for err in event["plugin_errors"]:
        print(err["path"])
    for err in event["mcp_server_errors"]:
        if err["type"] not in ("unknown_type", "invalid_config"):
            raise ValueError("unexpected type")
    return can_receipt
```

**Comment 1: version comparison.** Claude Code offers feature detection through the optional `capabilities` array, whose strings name the protocol behaviors the version implements, such as `interrupt_receipt_v1` or `interrupt_cancel_queued_v1`. Test for the one you need and ignore unfamiliar values.

**Comment 2: direct key access.** `plugin_errors` and `mcp_server_errors` are each omitted when there are no errors, so this code crashes on healthy runs.

**Comment 3: `path`.** Plugin error entries carry `plugin`, `type` and `message`. The `path` key is added when a `--plugin-dir` directory or archive itself fails to load, and it requires Claude Code v2.1.283 or later. It holds the resolved absolute path, which tells you which of several `--plugin-dir` values failed.

**Comment 4: skip categories.** `mcp_server_errors` lists `--mcp-config` entries that config validation skipped, each with `name`, `type` and `message`; those servers are missing from `mcp_servers`. The categories also include `url_missing_type` and `reserved_name`, and an unrecognized one counts as a generic skip. Fail on any non-empty array.

```python
def check_init(event):
    can_receipt = "interrupt_receipt_v1" in event.get("capabilities", [])
    plugin_errors = event.get("plugin_errors", [])
    mcp_errors = event.get("mcp_server_errors", [])
    for err in plugin_errors:
        print(err["plugin"], err["message"], err.get("path", ""))
    for err in mcp_errors:
        print(err["name"], err["type"], err["message"])
    if plugin_errors or mcp_errors:
        raise SystemExit(1)
    return can_receipt
```